The model gateway at an airline crew-rostering vendor is strict: it turns away any request that carries a header missing from its list. The list was written while the rostering agents ran on release 0.18.0 with traces being exported. The developer wants to know what to add before moving to 0.20.0.

The entry to add is `tracestate`. When trace export is on, a self-hosted Claude Managed Agents 0.20.0 server forwards the `tracestate` header that a caller sends, together with `traceparent`. This differs from how 0.18.0 treats trace export, so a list built for the earlier release may not cover it.

The developer allows `tracestate` on the gateway while the old release is still running. The same change belongs on each MCP server that the agents use, if that server also rejects headers it doesn't recognize.